Five researchers in a university lab want to use Claude from the lab's new Google Cloud project. Each is about to work through the whole setup alone, and their IT contact wonders whether all five really have to repeat every step.

They don't. On Claude on Google Cloud (Google managed), where Google operates the Claude models, two things must be true of the project before anyone can call Claude from it: the Agent Platform API is turned on, and a Claude model is enabled. Agent Platform is the Google Cloud service formerly called Vertex AI.

These two steps are done once per Google Cloud project, usually by an admin. The IT contact can handle them, and the researchers then skip ahead to giving their own accounts access. A second project would need the same two steps done for it.